**Returning a custom tool's output in an async tools session**

When an agent in Claude Managed Agents (beta) calls a custom tool in a session with async tools enabled, the client's code runs it and reports back. An allowed call is started as soon as its event shows up. Reading from the stream continues during the run, since the agent can carry on with other work in the meantime. The event that announces the call is `agent.custom_tool_use`, and the one the client sends once the tool finishes is `user.custom_tool_result`.